`claude-haiku-4-5-20251001` (Claude Haiku 4.5), set as the top-level `model` of a request that uses the beta advisor tool, is the executor: it does the task and consults an advisor model for guidance mid-generation. It accepts these advisors:

- Mythos: `claude-mythos-5-2`, `claude-mythos-5-1`, `claude-mythos-5`
- Fable: `claude-fable-5-2`, `claude-fable-5-1`, `claude-fable-5`
- Opus: `claude-opus-5-6`, `claude-opus-5-5`, `claude-opus-5`, `claude-opus-4-8`, `claude-opus-4-7`, `claude-opus-4-6`
- Sonnet: `claude-sonnet-5-6`, `claude-sonnet-5-5`, `claude-sonnet-5`, `claude-sonnet-4-6`
- Haiku: `claude-haiku-5-5`

Claude Haiku 4.5 is absent from the list, so it cannot advise itself.